Only two senior inspectors at a ceramic tile factory know the full routine for grading a kiln batch and writing it up. The developer of the plant's floor assistant has their checklist, a defect-scoring script and sample reports, and wants Claude to follow that routine rather than a generic one.

A custom Skill is the matching tool. Agent Skills are folders of instructions, scripts and resources that Claude loads dynamically for specialized tasks. From the beta launch on October 16, 2025 (`skills-2025-10-02`), developers could upload their own Skills to package domain expertise and organizational workflows. Uploads went through the Skills API, at these endpoints:

```
/v1/skills
```

The developer would gather the checklist, script and samples into one folder and upload it there. Custom Skills carried the same requirement as Anthropic's prebuilt ones: the code execution tool had to be enabled.